Omar looks after the PCs at a regional engineering office. On a batch of older Windows machines, `ssh -V` shows either nothing or a version below 9.4, and the staff want to work on remote servers from Claude Desktop with OpenSSH.

Those devices lack a usable client for SSH remote sessions, which is Microsoft OpenSSH 9.4 or later unless `sshClientPath` is set. Omar installs one:

1. He adds the **OpenSSH Client** optional feature in Windows and installs pending Windows updates. Microsoft's newer build is the alternative.
2. He checks the version again, then has each user quit and reopen Claude Desktop.
3. To move the hosts that a device already uses to the new client, he sets `sshTransport` to `system-openssh`.

The restart can cut short a turn that still runs on a host, if the reopened app fails to rejoin the engine.